**Questions and Answers: Everyday Work with Claude Code**

**Is Claude Code only for generating code?**
No. It is designed as a collaborative partner that stays involved throughout a software project, comparable to an additional engineer on the team. Its range runs from initial setup to deployment and support.

**Which routine chores can I hand over?**
Staging and committing changes to git, running tests, and managing dependencies are all tasks you can ask Claude to do. You describe the task in the conversation instead of moving back and forth between editor and terminal, which leaves your attention on the bigger picture. An illustrative request:

```
> Run the tests, then stage and commit the changes
```

**How do I start fresh once a task is finished?**
Use the `/clear` command. It clears the conversation history and resets Claude's context.

```
/clear
```

**My teammates and I want shared conventions, but I also have notes of my own. Do they all go in one place?**
They don't have to. Claude Code stores project knowledge in files named CLAUDE.md, and you can have more than one, each with its own scope. The Project file is the one that all engineers on the project share. The Local file holds your personal notes and is not checked into git.

**What about preferences that I want in every codebase?**
Those belong in the third scope, User. A User CLAUDE.md file is used across all of your projects.